**Most often tuned settings in regulatory-legal**

The cold-start-interview skill of the regulatory-legal plugin in Anthropic's claude-for-legal repository names three settings that people tune most often. They are the watchlist (which regulators the user actually cares about), the materiality threshold (what is immediate vs. digest vs. FYI) and the check cadence. The skill adds that when a digest feels off, whether too noisy or too quiet, the fix is usually in this configuration.